No second key, no replacement and no removal: those limits hold once an Owner or Primary Owner adds a customer-managed encryption key (CMEK) that covers an entire organization. Deleting the key in Google Cloud KMS would also put the protected data beyond Anthropic's ability to recover. This organization-wide, one-key arrangement is how CMEK works on Claude Enterprise. The workspace-level arrangement, where an admin attaches a key to a chosen workspace, belongs to Claude Platform.